**Limits of the SSH policy check in Claude Desktop**

The policy check in Claude Desktop 3.6556.1 or later asks Claude Code on an SSH host which permission rules apply in a remote session. Its result is Claude Code's own report from that host and not proof. A failed check blocks nothing, so the session goes on. Passing takes little: the check succeeds as soon as Claude Code lists a single one of the sent deny and ask rules as managed policy. That holds even when the host's own managed settings are what supply the rule, or when they replace other parts of the organization's policy.